Wei builds a writing assistant and sets aside one project area for a single large customer. He wants every model request through that area to identify that customer, and his current safeguard is a code review checklist.

The Claude API can enforce this. Create Workspace (`POST /v1/organizations/workspaces`) takes an optional `user_profile_id`, the ID of a user profile to attach to the Workspace. Every inference request through the Workspace must then name that profile, and the API rejects a request that names none or names a different one.

```json
{
  "name": "Dedicated Customer",
  "user_profile_id": "<USER_PROFILE_ID>"
}
```

The attachment is permanent for that Workspace: the user profile can't be replaced or removed later. The profile also can't be deleted until every Workspace that has it is archived. Wei confirms that he has the right profile ID before creating the Workspace.